Before each first call with a prospect, a sales engineer named Kofi opens three separate Claude conversations: one for company background, one for account history, one for internal chatter. Then he merges the notes himself.

Sub-agents in a Claude plugin match that division of labor. A plugin is a group of files that teaches Claude a specific job, and sub-agents are specialized helpers within it for complex tasks. In Kofi's case, one agent might research the company while another pulls data from the CRM and a third scans Slack for context. Each has its own focus and its own fresh context window. Sub-agents can run in parallel or in sequence. Kofi describes his call-prep routine when building the plugin, and Claude works out the right combination of components from that description. All paid Claude plans include plugins.